**`updated_at` and EFS status changes**

`updated_at` is a field on a Claude Platform user profile, spelled `updatedAt` in Java and PHP and `UpdatedAt` in C# and Go. A change in the customer's Enterprise Frontier Safeguards (EFS) status doesn't always update it. For a platform that offers EFS to its customers, the field therefore doesn't show which customers to check again. The status itself is held in the profile's `programs.efs` field.